**Briefing memo: status, API and hosting as three separate questions**

To: platform architects
Re: Claude classifier refusals on partner clouds

A classifier refusal is a normal response, with `stop_reason` set to `refusal`, that carries no answer or a partial one after a safety check declines a request. People ask whether a cloud "supports" it, which folds three questions together.

**Is it beta?** For the Messages API, no. The status reads Available on Amazon Bedrock, Amazon Bedrock (bedrock-runtime), Claude Platform on AWS, Claude Models on Google Cloud (Anthropic managed and Google managed) and Microsoft Foundry (hosted on Anthropic or on Azure). A shared status doesn't imply a shared model list.

**Which API?** Managed Agents has a refusal listing, in beta, on Claude Platform on AWS, the only AWS route with one. Amazon Bedrock, Amazon Bedrock (bedrock-runtime), Claude Models on Google Cloud and Microsoft Foundry show the Messages API and nothing else.

**Does the variant matter?** On Google Cloud it doesn't. The Anthropic managed and Google managed offerings have one list, which matches the Claude API's Messages API list: Claude Fable 5.2, 5.1 and 5, Claude Mythos 5.2, 5.1 and 5, Claude Opus 5.6, 5.5 and 5, Claude Sonnet 5.6 and 5.5, and Claude Haiku 5.5. On Microsoft Foundry it does. Anthropic hosting shares that full list, whereas Azure hosting is limited to Claude Opus 5.5, Claude Opus 5, Claude Sonnet 5.6, Claude Sonnet 5.5 and Claude Haiku 5.5, with no Claude Opus 5.6, Claude Fable or Claude Mythos entry.